Stripe, Paddle and Polar are the three billing providers named as sources of coupons that founders can sync into a SaaS coupon marketplace available to Claude as a plugin. The plugin is Dealpuffin, and the claim comes from its Claude marketplace listing, which says the syncing happens through the Dealpuffin skill and remote MCP (Model Context Protocol) server.